**Reusing functions that already live in the app**

A developer has a desktop program for analyzing lab measurements, full of Python helper functions. He wants Claude to combine those helpers in scripts without restructuring the program.

Client-side direct execution is a do-it-yourself form of programmatic tool calling, the pattern in which Claude calls tools from code. The developer provides Claude with a code execution tool and describes which functions exist in that environment. When Claude calls the tool with code, his application runs it locally, where the functions are defined.

The benefits are minimal re-architecting and full control over both the environment and the instructions. The costs concern safety: untrusted code runs outside any sandbox, and tool calls can be vectors for code injection. A measurement file containing executable text becomes dangerous if a tool's output is interpreted or run as code.